**Q: Confused by duplicate names. `workspace_id` shows up in my profile file, as `ANTHROPIC_WORKSPACE_ID`, and as an Anthropic Terraform provider argument. Same setting three ways?**

They're two different things that share a name. The provider's own `organization_id` and `workspace_id` arguments are read only from the provider block; nothing in the environment or a profile fills them in.

The other two belong to the credential. `ANTHROPIC_ORGANIZATION_ID` and `ANTHROPIC_WORKSPACE_ID` are federation environment variables, and a profile file's settings of the same names are credential settings too. A profile's `workspace_id`, for instance, names the workspace to sign in to.

So on the Claude API you still write `organization_id` in the block, where it's required, and add `workspace_id` there if you want the workspace check, whatever your profile or environment holds.